Several files can be brought into one Claude Code message, and their paths don't need to be typed out in full. Path completion comes from a suggestion menu where Tab finishes the entry, and both absolute and relative paths are accepted. All of this belongs to the `@` reference syntax: enter `@` to bring up the menu, and repeat it per file, as in "@file1.js and @file2.js".